**Q: Some credentials in my Anthropic vault are tied to an environment variable. When I list them in Terraform, what can I find out about those?**

You can read three things. The `anthropic_beta_vault_credentials` data source in the Anthropic Terraform provider (`anthropics/anthropic`, public beta) exposes them under `items.auth.environment_variable`. The String `secret_name` is the name of the environment variable. The nested attribute `injection_location` describes where in the outbound request the secret value is substituted. The nested attribute `networking` describes the outbound hosts on which the secret value is substituted. All three are read-only, as is the whole `items` list that the data source returns for the vault given in `vault_id`.